Acting on work faster in Asana is supported by a feature that brings up insights and recommendations from across work and tools; it is called Smart chat. Staying current on tasks, projects or portfolios, with proactive insights about a user's most important initiatives, is the job of Smart summaries. Each is part of Asana AI and relies on Claude, as Anthropic's customer story reports.